**My internal MCP server wants credentials. Where do they go when the worker is the client?**

They go on the MCP transport, the object that carries requests to the MCP (Model Context Protocol) server. When you wrap a server as custom tools for Claude Managed Agents (beta), a bare Python call like `streamable_http_client(MCP_SERVER_URL)` connects without authentication. To authenticate, configure the option that your language hands to the transport:

| Language | What to configure |
| --- | --- |
| Python | `http_client` |
| TypeScript | `requestInit` |
| Go | `HTTPClient` |
| C# | `AdditionalHeaders` |
| Java | `.customizeRequest()` |
| PHP | `headers` |
| Ruby | `headers` |
| Rust | `.custom_headers()` |